**Four questions a new teammate asks about dreams in Claude Managed Agents**

*Our agent already writes to a memory store. What would a dream add?*

A memory store is where an agent records what it learns while working. Each write is local and incremental, so after many sessions the store holds repeated entries, entries that disagree with each other and entries that have gone out of date. A dream is a job in which Claude reviews past sessions and curates that memory. Dreams are in research preview on the Claude API, and access has to be requested.

*Could a poor run damage the memory we have now?*

No. The store passed in as input is never modified. The dream writes to a second store, called the output memory store, which you can inspect first and throw away if the result disappoints you.

*Where do dreams stand on zero data retention?*

Dreams are not eligible for zero data retention (ZDR). The one exception is self-hosted Managed Agents under Legacy ZDR. Sessions are stateful resources, and a session's transcript persists until you delete it.

*What if we want to write the prompts ourselves?*

Build your own dream. The Claude Cookbook recipe "Dreaming with a dynamic workflow" shows how to do that with prompts and models you pick. In a custom version, you decide when the process runs, which transcripts it reads and what it does with them.